**How to Fill In the Three Sections of a "What to Expect" Document**

The prospect-intake skill in Anthropic's Claude for Financial Advisors plugin supplies a "What to Expect" template for a prospect, that is, a potential client of the advisor. Below its header, the body has three numbered parts, and each is completed in a different way.

**Step 1: Replace the placeholder under "What We Received."** Name the files and accounts that were reviewed, using plain English. If the materials were a retirement plan statement and an export from a brokerage account, the template's own sample phrasing fits: "your 401(k) statement and brokerage account export."

**Step 2: Keep the sentence under "What Happens Next."** This part has no bracketed field to fill. It informs the prospect that work on the full proposal is now under way and that the proposal draws on the information the prospect provided.

**Step 3: Get two details from the advisor for "Who You'll Hear From, and When."** The section is one line with two fields:

```markdown
**Point of contact:** [name — ask the advisor, don't invent] · **Timeline:** [advisor-provided timeframe — ask the advisor, don't invent]
```

Both placeholders carry the same instruction to Claude. The name of the person the prospect will hear from must come from the advisor, and so must the timeframe. When either detail is missing, the template calls for a question to the advisor, and a made-up name or timeframe is ruled out.